**A channel rule already covers our Slack Connect channel, so Claude Tag should be able to use the AWS role in that bundle. Why does it say the connection isn't available?**

A channel rule alone isn't enough there. In Claude Tag, federated connections such as an AWS role sit in bundles, and where the bundle is attached affects whether Claude can use them in three kinds of channel: one that includes a Slack guest, one shared with another company through Slack Connect, and one shared across workspaces in your Enterprise Grid.

Before changing the attachment, decide whether the other company's people should be able to have Claude use everything in the bundle. If they shouldn't, ask from a channel that has no guests and isn't shared.